Following a company closely involves reading what was said on its earnings calls, knowing when earnings reports and IPOs are scheduled, watching insider transactions and institutional holdings, and checking its stock splits and dividends. Each of these tasks is named among the capabilities of the Alpha Vantage MCP Server, a market data plugin that can be added to Claude from the Claude marketplace.